Sofia just wrote her first set of project instructions for a research codebase. To test whether the assistant had picked them up, she buried an odd phrase in the file and asked it to repeat the phrase back.

Claude Code provides a direct check. After creating a CLAUDE.md, the markdown file of persistent instructions stored at `./CLAUDE.md` or `./.claude/CLAUDE.md` for a project, she starts a new session and runs:

```
/context all
```

She then looks at the list under **Memory files**. If her CLAUDE.md appears there, it loaded. The check is done in a new session, which fits how these files work: Claude reads them at the start of every session. Sofia can delete her planted phrase and rely on the list instead.